# Field guide to `tool_info` in Inference hooks

Each `tool_use` block in a tool call frame, the request that Inference hooks (Claude Enterprise only) sends your AI security server when Claude produces tool calls, carries a `tool_info` object. It identifies who runs or provides the tool. It says nothing about what the tool can reach.

**`type`** is the one field every tool has. Fields that don't apply or aren't known are omitted and never set to `null`, so `{"type": "client"}` is a complete object.

| Value | Meaning |
| --- | --- |
| `"platform"` | The Claude API runs the tool while serving the request. |
| `"application"` | Anthropic runs it as part of the requesting application. |
| `"third_party"` | It lives on a server Anthropic knows of, such as a connector or MCP server. Anthropic hasn't necessarily vetted that server. |
| `"client"` | Any other tool, usually one the calling application runs. |

More values might be added. Answer an unfamiliar one with a verdict rather than an error, and expect no other field beside it.

**`tool_type`** appears on all platform tools and some client tools. It is the versioned type of a tool Anthropic defines, for example `web_search_20250305`. Compare the whole string; don't extract a name or date from it.

**`toolset_name`** appears on some tools and names their server or tool group. It isn't a stable identifier.

**`origin`** appears on some third-party tools. It holds the scheme, host, and non-default port of the server's URL, and may be a private or local address, `localhost` included. When it is missing, the origin is unknown, which is different from safe.

**`verified_origin`** accompanies every `origin`. It is `true` only when Anthropic itself connects to the server. A `false` value means just that Anthropic hasn't confirmed the origin.